A developer filling in the model name for a Google Cloud deployment might be tempted to add a prefix or to attach a date after an `@` sign. Neither belongs there when Anthropic is the operator. The correct value is the ordinary Claude API ID, for instance `claude-opus-5-6` or `claude-sonnet-5-6`, exactly as written. This rule applies to Claude Models on Google Cloud (Anthropic managed), the offering reached through a Google Cloud project with Google credentials.